Your manifests define what to delete if they are how a Claude Enterprise MCP tunnel stack reached the cluster. Scale the deployment to zero and wait for the gateway pods as a Helm install would, skipping both `helm uninstall` and the `&&` in front of it. With the pods gone, remove from the cluster the resources listed in that install's manifests. For any other removal step with no tool-specific instructions, use the Helm ones. These rules cover installs made with `kubectl apply`, including Kustomize.